**Does result size matter for programmatic tool calling?**

*My log tool returns huge dumps. My status tool returns one word. Same treatment?*

No. Programmatic tool calling on the Claude API lets Claude's code call tools inside a code execution container (`code_execution_20260120` or later). It pays off when results are large and can be filtered, aggregated or summarized before they enter Claude's context. Your log tool fits, as in this Python that Claude might write:

```python
server_id = "srv-01"
log_text = await fetch_logs({"server_id": server_id})
errors = [line for line in log_text.splitlines() if "ERROR" in line]
print(f"Found {len(errors)} errors")
```

The status tool depends on volume. A small number of calls with small responses is a weak fit, particularly on a conversation's first turn, because container and script overhead can be larger than the savings.